Lena is building the agenda screen for a multilingual medical-education conference hosted on Zoom Events. It must show each talk's details, its interpreters, its polls and its livestream setup, and it needs a token for a ticket holder to join.

Her app only reads data, so the relevant Zoom classic OAuth scopes are `zoom_events_sessions:read` and `zoom_events_sessions:read:admin`. The Zoom plugin's classic scopes reference, in Anthropic's knowledge-work-plugins repository, describes both as "View event session information". A scope is the permission requested during OAuth.

Seven APIs fall under each: List sessions, Get the session information, List session reservations, List session interpreters, List session polls, Get session livestream configuration, and Get ticket session join token by Event ID and Session ID. That last API gives Lena the join token, looked up by event and session.